**Some of my Cowork artifacts open at claude.ai and others only show up in the desktop app. What decides that?**

The creation date decides it, and the cutoff is August 19, 2026. Claude Cowork artifacts created on or after that date are available in both the Claude Desktop app and on the web. Live artifacts created before August 19, 2026 are available in the desktop app only.

A live artifact you built in July 2026, for example, has to be opened in Claude Desktop. An artifact from September 2026 is available in either Claude Desktop or your browser.